**Q: Our group also does some antibody humanisation and literature mining. Wouldn't it be safer to add a line for each to our Binder Gauntlet statement so everything is covered?**

No. Anthropic's Binder Gauntlet guide (anthropics/life-sciences on GitHub) tells adopters not to add unrelated activities to the binder design statement in order to "cover" them. Both of your activities are among its three examples, which are antibody humanisation, clinical protocol review and literature mining. Work of that kind should be declared as its own use case. The binder statement is a declared use case, the description of intended work that the access program reviews your traffic against, and it covers computational design and in-silico screening of de novo protein binders.